An empty `thinking` string in a `thinking_delta` event is normal in a streamed Claude Messages API response, and it does not prove that the block will stay textless, since a block with text may open with empty deltas. In another case, one or more empty deltas come first and the signature follows. That sequence is what a thinking block holding reasoning streams when the thinking display setting is `"omitted"` or the beta value `"updates"`.